**Should I revoke the old CA certificate on my MCP tunnel before uploading the new one? I assumed there's only one slot.**

Revoke it last. An MCP tunnel on Claude Platform (research preview) holds up to two active CA certificates, which exists so you can rotate without downtime. A tunnel left with no active certificate cannot accept connections.

In the Claude Console, work in this order:

1. Register the new certificate next to the old one in the tunnel's **Certificates** section.
2. Redeploy your proxy with the new key pair.
3. Confirm that traffic is flowing.
4. Click **Revoke** on the old certificate's row.

The old entry won't vanish afterward. It remains in the list, marked with a **Revoked** badge.